**Worked example: a review and a test run as two subagents (Python Claude Agent SDK)**

**Goal.** Have one Claude Agent SDK program review a module and run its tests. The two jobs do not depend on each other, so each goes to a subagent, a separate agent instance spawned by the main agent.

**Choosing how to create them.** Subagents can come from the `agents` parameter in the `query()` options, from markdown files in `.claude/agents/` directories, or from the built-in `general-purpose` subagent. This example uses the `agents` parameter.

**Writing the definitions.** In Python, `agents` is a dict from names to `AgentDefinition` objects, and the resulting options are passed to `query()`.

```python
from claude_agent_sdk import query, ClaudeAgentOptions, AgentDefinition

options = ClaudeAgentOptions(
    allowed_tools=["Read", "Grep", "Glob", "Agent", "Bash(npm test *)"],
    agents={
        "code-reviewer": AgentDefinition(
            description="Use for quality, security, and maintainability reviews.",
            prompt="You are a code review specialist.",
            tools=["Read", "Grep", "Glob"],
            model="sonnet",
        ),
        "test-runner": AgentDefinition(
            description="Use for test execution and coverage analysis.",
            prompt="You are a test execution specialist.",
            tools=["Bash", "Read", "Grep"],
        ),
    },
)
```

**Picking the tools.** The reviewer only inspects code, so `["Read", "Grep", "Glob"]` keeps it read-only. The test runner must execute test commands, so its list, `["Bash", "Read", "Grep"]`, includes Bash. Listing a tool in a subagent's `tools` makes it available without pre-approving it; `allowed_tools` is the auto-approval list.

**Timing.** Subagents can run concurrently, so independent subtasks complete when the slowest one does, instead of taking the combined time of all. A larger code review can use the same property by running `style-checker`, `security-scanner` and `test-coverage` subagents at the same time.